**Our Claude Enterprise org has never had HIPAA on, and people use connectors and cloud sessions daily. What happens to those when we enable it?**

They turn off. First-time enablement applies the unified HIPAA configuration and brings every change that an organization moving from chat-only HIPAA coverage gets, with these differences:

- All connectors, built-in integrations, desktop extensions, and network egress turn off, and some default connectors are removed.
- Cloud sessions, Remote Control, and cloud scheduled tasks turn off even if they were on.
- Of the cloud features, only unified Claude (chat plus Cowork in one experience) can stay on, with code execution, and only if members could already use it.
- Computer use, feedback, ratings and surveys, sharing chats outside your organization, and some other features become unavailable.